Jobs at a beekeeping-supply research service start their timer the moment a customer submits a question. The developer has added Anthropic's time-matters sentence and an `[elapsed 252s]`-style stamp to each request, and wonders whether the reported savings came from a timer that worked the same way.

The wording and format match what Anthropic ran on September 24, 2026, with Claude Opus 5.5 on the Claude API, but two details of those runs differ from what one might assume. Their clock began at the first token of the first response, not at the start of the task. And in the team runs, where a lead agent could start helper agents, a helper's report reached the lead as a separate message after the clock, not inside the last tool result. A service that counts from submission is using a different starting point from the measured runs.